Picture a gateway that resells Claude API access to many developers, with all their requests arriving under the gateway operator's organization. If one developer's usage leads Anthropic to impose a restriction or a ban, it can land on the operator's whole organization. That exposure exists when end customers, the people using Claude through an organization's product or platform, send traffic that carries nothing to separate them. The missing piece is user profiles.